**The Claude Tag session sandbox**

In Claude Tag, which runs Claude in Slack, the sandbox is the isolated environment where a channel request executes. Every channel request goes there along the same path, regardless of whether a person typed the message or a schedule triggered the task. The credentials you provision for Claude Tag are not placed inside that sandbox, for typed and scheduled requests alike.